**Checking completion, errors and follow-up before Claude stops**

Before Claude finishes in Claude Code, you may want three things reviewed together: whether all user-requested tasks are complete, whether any errors need addressing, and whether follow-up work is needed. A single prompt can list them all and instruct the evaluating model to answer in one of two forms, the first to allow stopping and the second to keep Claude working:

```json
{"ok": true}
```

```json
{"ok": false, "reason": "your explanation"}
```

Such a prompt belongs in a prompt hook on the `Stop` event. For deciding whether a subagent should stop, the identical format goes on `SubagentStop`.